Priya leads a payments team that keeps its review rules in a file at the top of the repository. Before each local review, her developers pasted those rules into the Claude Code prompt, and some of them forgot.

Claude Code 2.1.333 (November 30, 2026) removed that step by adding REVIEW.md support to the `/code-review` command. With that release, local reviews began following the REVIEW.md file at the root of the repository's default branch.

Two details decide which file counts: it is the root REVIEW.md, and it is the copy on the default branch. Priya therefore merges her rules into a root-level REVIEW.md on the default branch, confirms with `claude --version` that everyone has 2.1.333 or later, and has the team run `/code-review` without pasting anything.